Where do an MCP server's auth details or a command-line tool's API key go when you build on the Claude Managed Agents beta? The platform has a dedicated place for storing such credentials, including keys for SDKs, and its name is Vaults. Each stored credential has a type: `static_bearer`, `mcp_oauth` or `environment_variable`.